With a hackathon demo hours away, a team building a podcast production helper needs Claude to reach an episode-library server that demands OAuth sign-in. Nobody has written a login flow.

For testing, the MCP inspector can produce an access token for the MCP connector, the Messages API beta that calls remote Model Context Protocol (MCP) servers. With Node.js installed, run:

```bash
npx @modelcontextprotocol/inspector
```

1. Under **Transport type** in the left sidebar, select **SSE** or **Streamable HTTP**.
2. Enter the server's URL.
3. Click **Open Auth Settings**, then **Quick OAuth Flow**, and authorize on the OAuth screen.
4. In **OAuth Flow Progress**, click **Continue** until **Authentication complete** appears.
5. Copy the `access_token` value into the `authorization_token` field of the server's entry in `mcp_servers`.

This token serves testing. Obtaining tokens before each API call needs them, and refreshing them as needed, remains the developer's responsibility.